**Streams through Claude apps gateway that always stop at the same moment**

When streaming responses passing through Claude apps gateway on Google Cloud break off after a fixed length of time, the front-end request timeout is the cause. The elapsed time points to the platform default involved: 30 seconds belongs to the load balancer backend service behind GKE Ingress, while 300 seconds belongs to Cloud Run. A Cloud Run service is fixed by including `--timeout=3600` in the deploy command. A GKE deployment is fixed on the gateway's Service, by attaching a BackendConfig that sets a higher `timeoutSec`.